Students at a coding bootcamp bring their Claude-based tutor two kinds of request it cannot satisfy. Some ask about a framework release that came out after Claude's training cutoff. Others paste a link to an assignment page and ask what step four means.

Web search / fetch on the Claude API covers both. It supplies information past Claude's training cutoff, such as news, current events and recent docs, and it supplies the content of a specific URL. For the new release, Claude issues a search query. For the pasted link, Claude issues the URL. Anthropic executes the request and returns results with citations, so the tutor can point students to where an answer came from.

The tool is server-side: the bootcamp's developer declares it in `tools`, and it runs entirely on Anthropic infrastructure.